# Self-test: Claude Managed Agents with cURL and bash

Try each exercise before reading its answer. All four concern raw HTTP calls to the Managed Agents beta.

**Exercise 1.** A request sends only `Content-Type: application/json` and `x-api-key: $ANTHROPIC_API_KEY`. Which headers are missing?

*Answer.* Two of the four: the version header `anthropic-version: 2026-10-21` and the beta header `anthropic-beta: managed-agents-2026-04-01`.

**Exercise 2.** A script makes many calls. Show a way to write the headers a single time in bash.

*Answer.* Store them in an array named `HEADERS`, then expand the array in each command:

```bash
HEADERS=(
  -H "Content-Type: application/json"
  -H "x-api-key: $ANTHROPIC_API_KEY"
  -H "anthropic-version: 2026-10-21"
  -H "anthropic-beta: managed-agents-2026-04-01"
)
# each call then includes "${HEADERS[@]}"
```

**Exercise 3.** Using that array, create a cloud environment with limited networking that may reach `api.example.com`.

*Answer.* List the host in `allowed_hosts`, which belongs in the `networking` object beside `allow_package_managers` and `allow_mcp_servers`:

```bash
curl -X POST https://api.anthropic.com/v1/environments \
  "${HEADERS[@]}" \
  -d '{
    "name": "restricted-env",
    "config": {
      "type": "cloud",
      "networking": {
        "type": "limited",
        "allow_package_managers": true,
        "allow_mcp_servers": true,
        "allowed_hosts": ["api.example.com"]
      }
    }
  }'
```

**Exercise 4.** A session was created with the ID `sesn_abc123`. Give the address of its trace, and say when the address changes.

*Answer.* For a key in the Default workspace, the trace is at `https://platform.claude.com/workspaces/default/agents/sessions/sesn_abc123`. For a key in any other workspace, the word `default` is swapped for that workspace's ID.